The `developer` and `user` roles give a partial view in the console of a self-hosted Claude Managed Agents server. People with either role see all environments. For agents, sessions, vaults, memory stores, and skills, they see just the items they created under their own sign-in. Administrators, by contrast, see everything on the server. Roles govern visibility in the API as well.